**Reminding users to import from Claude for Government Web**

Because every user has to run their own import from the retired Claude for Government Web app into Claude Desktop, administrators may want to prompt people who haven't done it yet. Claude for Government has a setting for this reminder. An administrator opens the **Config** page and turns on the switch labeled **Show the Claude for Government Web import banner**.